A recipe-app startup is about to hand its Kubernetes cluster to a new platform team. Its founder remembers using a key once, in a Helm install that linked Claude to the ingredient database, and assumes that the key vanished when the command finished.

It didn't. That was a Tunnels API key for a research preview MCP tunnel in Claude Enterprise, and Helm records it in its release history Secrets. The key stays recoverable from the cluster until someone revokes it.

Revocation belongs before the migration starts. An Owner (Owner or Primary Owner) opens **Organization settings > Tunnels**, clicks **Manage keys** under **Tunnels API**, and revokes the key there. The rule repeats afterward: each later use of such a key is followed by another request to the Owner to revoke it.